A help desk tool at an architecture firm shows each employee a timeline titled "Things you did in Claude." One employee insists that she never performed an action listed there. The developer had treated every event carrying her email address as her own doing.

The timeline draws on the Compliance API Activity Feed, where each activity has an `actor` object describing who or what performed it. An `actor.type` of `user_actor` appears when a signed-in claude.ai or Claude Console user took the action, and it carries `email_address`, `user_id`, `ip_address` and `user_agent`.

That type is not proof of a personal action. Processes that Anthropic runs on a user's behalf can show up as `user_actor` for that user instead of `system_actor`, the type for automated background processing by Anthropic systems. A title such as "Activity attributed to your account" describes these entries accurately.